**`workspaceID:` precedence over a header middleware (PHP)**

`workspaceID:` names the workspace on an individual `create()` call in the Claude API PHP SDK. It is one of two options for an API key that isn't scoped to a single workspace; the other is a client-wide middleware that sets the `anthropic-workspace-id` header. When a client has the middleware and a call also passes `workspaceID:`, the call's value wins.

```php
$message = $client->messages->create(
    model: 'claude-opus-5-6',
    maxTokens: 1024,
    messages: [['role' => 'user', 'content' => 'Hello']],
    workspaceID: 'wrkspc_...',
);
```